Whether a health figure was looked up or newly calculated matters to anyone who plans to cite it. For Global Burden of Disease (GBD) data accessed through Claude, the marketplace listing addresses the point: results are retrieved straight from the GBD database, and no new values are modeled or generated by the connector. This applies to the connector named IHME GBD, which covers the Institute for Health Metrics and Evaluation's study.